The **HIPAA compliance** card appears in the Claude Console for Claude Models on Google Cloud (Anthropic managed) subject to active negotiated pricing with Anthropic, one of the requirements for enabling HIPAA readiness. It may lag behind the pricing: a day or more can pass after the pricing takes effect. Should the card stay absent, or should your organization fall short of the requirements, contact your Anthropic account representative or the Anthropic sales team at `claude.com/contact-sales`. Enabling HIPAA readiness is permanent.